**Q: User role options in the ai-governance-legal setup?**

There are three. The cold-start interview for ai-governance-legal, a plugin in Anthropic's claude-for-legal repository, asks who will be using the plugin day to day:

1. **Lawyer or legal professional:** an attorney, a paralegal, or legal ops working under attorney oversight.
2. **Non-lawyer with attorney access:** for example a founder, business lead, contracts manager, HR or procurement person who has an in-house or outside attorney to consult.
3. **Non-lawyer without regular attorney access:** someone handling the work themselves.

The second and third options differ only in whether there is an attorney the user can consult.